**Two jobs running side by side in separate sandboxes**

An application might have Claude analyze sales data in one container and log files in another. Neither job can touch the other's container or the host system, and each reaches files only in its workspace directory. Both containers fall under the workspace of the request, following the same rule as the Files API. These guarantees are the sandbox isolation, file access limit and workspace scoping of the Claude API code execution tool.